"Do we need a separate profiling project before comparing models?" asks the engineer maintaining a real-estate listing writer on the Claude API. He has already run the current setup through the eval several times to measure run-to-run noise.

Those baseline repeats supply most of what is needed. A cost search over Claude model tier × effort begins with a round-0 diagnostic, and two of its three signals, output-token share and turns per task, are read straight from the transcripts of the repeats already run for the noise bar.

Only the third signal requires new spending. Effort sensitivity is measured by running one or two cheap cells (a cell is one model at one effort level) on the old model at a different effort. A low-effort run here also gives the billing texture later used to project each new tier's low-effort cost.